A person who opens a summary of their Claude usage on the web and then on a phone will normally find the same one for the same period. That happens because Claude saves the monthly recap. To get a newly generated version for the range on display, such as "Past month," the person clicks the refresh icon beside the range dropdown. Memory must be on for the recap to appear, and the supported plans are Free, Pro, Max, and Ultra, with Team and Enterprise excluded.